When a gym chain moved to a cheaper plan, the developer of a member-messaging tool removed the chain's "qualified" flag and closed the ticket. The chain's requests kept going out exactly as before.

The flag is the `efs_edc_20261119` mark on the end customer's user profile in the Claude API. It tells Anthropic that the platform established the customer's eligibility for zero data retention (ZDR). Clearing it doesn't stop ZDR for anyone. To end ZDR for the gym chain, the platform has to stop sending the chain's requests with ZDR, and this has to come before any removal of the mark.

Whether the mark goes at all is a second question. It should be removed only if the end customer doesn't also have Enterprise Frontier Safeguards through the platform. If the gym chain has that through this vendor, the traffic changes and the mark stays.